**How is Claude supposed to work out what prior knowledge a below-level science scaffold should build on in `k12-lesson-differentiation`?**

The skill's science reference in anthropics/k12-teacher-skills tells Claude to use the DCI (disciplinary core idea) code from the lesson's Performance Expectation. NGSS (Next Generation Science Standards) DCI progressions are explicit: the same core idea appears at K–2, 3–5, 6–8 and 9–12 at increasing sophistication. Claude identifies the conceptual model that students in the prior grade band built for that DCI, uses it as the scaffold's bridge, and names it as the prerequisite in the Three-Dimensional Map.

This is typically a within- or adjacent-grade-band dependency, not a cascading cross-grade chain. For example, below-level students might apply the prior grade band's model of energy transfer to explain the new phenomenon, rather than receive an easier investigation.